**Our agent puts a live counter in the system prompt. What will Claude Mythos 5.2 do on the next turn: warn me, ignore it, or fail?**

When the Claude API enforces the preserved-thinking check, the request fails with a 400 error by default. Each `thinking` block from Claude Mythos 5.2 has a `signature` that records the top-level `system` prompt, the `tools` and every message before it. Your counter changes the system prompt, so a replayed block no longer matches, and the same stale block fails again on every later request that replays it. Having the block dropped instead (`drop_block`) happens only if you opt in, and it silently loses that reasoning. A counter is an accidental edit, so remove it from the system prompt.